Three Slack pings will not come from Claude: @everyone, @channel and @here. A person who tags Claude in and hopes it will send one of these should plan differently, because Claude Tag never uses them. For reaching several people at once, Claude can instead be asked to notify a user group, which works as long as the workspace's Claude app doesn't predate the Slack permission required for group mentions.